Judgment in finance starts before the core analysis: someone must decide whether filings, transcripts or market data are the right sources and reconcile the nuances of each company or transaction. Public finance benchmarks, according to Anthropic's "How to evaluate new models," usually hand the model the source text and check a sub-skill or a final number. The argument that finance sets a higher bar for its people comes from Alex Wang, Applied AI at the finance AI platform Rogo.